The build configuration in the Canopy build plan (`prompts/canopy/BUILD_PLAN.md`, archived repository anthropics/riv2025-long-horizon-coding-agent-demo) sets up the frontend of a JIRA-like app. Vite is configured for static build output, styling uses Tailwind CSS v4 with the `@tailwindcss/vite` plugin, and React Router handles client-side routing. The output is optimized for CDN delivery through code splitting and minification. Source maps are included for debugging and are optional in production.